A grant-writing tool for nonprofits lets Claude gather budget figures through tools and then draft a long proposal. The developer is listing what can be adjusted while the run is in progress: more room for the draft, a shorter history, perhaps an extra user note or a second attempt at a cut-off turn.

On the Claude API's SDK tool runner (beta), the output token limit can be changed during the loop. To shorten the history, compact the conversation. Appending messages, retrying a turn, and editing a tool result before it's first sent all depend on the SDK in use. The Go runner, for instance, always appends the assistant message and tool results, while a Java call to `setNextParams()` inside the loop discards the message just yielded. Editing what the runner already sent should be avoided.